**Stop hook notifications in Claude Code**

A Stop hook is something you configure in Claude Code, and one use for it is receiving a desktop notification when a long-running task completes. With the hook set up, an engineer can hand Claude a lengthy job and learn from the notification that the work is done. The Claude Code champion kit lists this technique, under staying informed during long tasks, among those that most reliably move someone from a first trial to daily use.